A museum's developer is requesting an API key for a job that lists Claude's Slack tool sets and then assigns one to the exhibitions channel. The admin replies with a question: which permissions should the key carry?

Those tool sets are Claude Tag Bundles, named sets of access attached to Slack channels or workspaces. The Claude Tag API (beta, Claude Enterprise organizations only) works with an Enterprise Admin API key placed in `ANTHROPIC_API_KEY`, and two scopes matter:

| Scope | Needed for |
|---|---|
| `read:claude_tag` | Reading, such as listing Bundles |
| `write:claude_tag` | Making changes, such as attaching a Bundle |

Because the museum's job reads first and then attaches, the developer asks for both scopes. A report that only lists Bundles needs `read:claude_tag`. These scopes come in addition to the general Claude Tag API prerequisites.